**Compaction on an append-only message thread**

Compaction means replacing a long conversation history with a shorter summary. On a message thread, the beta Claude API feature (header `message-threads-2026-08-12`) that holds a conversation on the server for a short time, it cannot be done in place: the thread is append-only, so turns that are already stored stay as they are. Compacting therefore means beginning a second thread whose starting point is the summary. That summary has two possible authors. Your own code can produce it, or the API can produce it when the conversation reaches a token threshold.